**Sign-in with Claude works end to end after I overrode the token request in my auth library. Does a successful login show that the library's validation still runs?**

No. Replacing a library's token request with your own can make it skip two sets of checks: the check of `state` and `iss` on the callback (Step 2), and validation of the ID token, including its signature (Step 4). NextAuth.js v4 is a library that skips them in this situation. If yours does too, write the checks yourself: verify `state` and `iss` before you exchange the code at `auth.claude.com`, then validate the returned ID token before you create or link an account. Sign in with Claude is a beta service, so its behavior can change.